**Q: I set `permission_mode="dontAsk"` in my Python Agent SDK script, figuring it means "don't ask, just do it." Is `"auto"` the same thing under another name?**

Neither mode works that way. In the Python Agent SDK's `PermissionMode`, `"dontAsk"` avoids the question by refusing: a tool call that would otherwise have shown a permission prompt is denied. It does not approve those calls for you.

The `"auto"` mode uses a different mechanism. A model classifier reviews actions such as shell commands and network requests.

```python
from claude_agent_sdk import ClaudeAgentOptions

deny_prompts = ClaudeAgentOptions(permission_mode="dontAsk")
classifier_review = ClaudeAgentOptions(permission_mode="auto")
```

Choose `"dontAsk"` when anything that needs a prompt should be denied, and choose `"auto"` when you want a classifier to review those kinds of actions.